**My Zoom redirect URI is basically the same as the one in my app's config, apart from a slash at the end. Could something that small matter?**

Yes, it can. The partner-built Zoom plugin's OAuth guide warns that in User Authorization OAuth the redirect URI, the address Zoom sends the user back to after they click "Allow", must match exactly. It names three details that count: the trailing slash, the protocol and the port. The value has to match your marketplace app configuration. A URI ending in `/callback` and one ending in `/callback/` are therefore different, as are `http` and `https` versions of the same address. In the guide's example the value comes from `ZOOM_REDIRECT_URL` and is sent in both the authorize redirect and the token exchange.